**Q: I've built plenty of proof charts by hand and I dislike noise. Why is the litigation-legal `/claim-chart` skill set up to err toward flagging too many gaps?**

The skill, in anthropics/claude-for-legal, weighs the two possible errors by whether they can be undone. It calls under-flagging a gap a one-way door and gives three examples: a complaint filed without plausibility on an element, an MSJ (motion for summary judgment) response served without evidence for a disputed element, and a case tried without proof of damages. Over-flagging it calls a two-way door, because the attorney clears flags in review. For that reason its default is biased toward over-flagging.